**Why an earlier paid plan may not come back after a Claude gift**

Suppose a person had a paid Claude plan, received a gifted plan, cancelled, and then resubscribed while the gift was still running. The gift expires on its original end date, and their previous paid plan does not start up again. Had they cancelled without resubscribing, they would have kept the gift through its end date and then landed on the Free plan. These are the cancellation rules for gifted Claude plans.